An infrastructure engineer has written out a complete description of a long refactor and trusts his coding assistant to carry it through safely. The frequent check-ins still slow everything down, and he would like the work to move without them.

Claude Code's auto mode is meant for this case. In its April 16, 2026 guidance on Claude Opus 4.7, Anthropic said auto mode cuts cycle time for tasks where the user trusts the model to execute safely without frequent check-ins. It called auto mode an especially good fit for long-running tasks where full context was provided up front, which matches his refactor.

As of April 16, 2026, auto mode was available in research preview for Claude Code Max users, toggled on with Shift+Tab. Anthropic frames it as something to use when appropriate, so the condition of trusting safe execution on that particular task still applies.